A pathology fellow has sequenced cancerous tissue and healthy tissue from the same person and needs to record which file is which before variant calling. The nextflow-development skill in Anthropic's Bio-Research plugin, from the knowledge-work-plugins repository, shows the samplesheet format for the nf-core sarek pipeline, which handles WGS/WES data. Its columns are `patient,sample,lane,fastq_1,fastq_2,status`:

```csv
patient,sample,lane,fastq_1,fastq_2,status
patient1,tumor,L001,/abs/path/tumor_R1.fq.gz,/abs/path/tumor_R2.fq.gz,1
patient1,normal,L001,/abs/path/normal_R1.fq.gz,/abs/path/normal_R2.fq.gz,0
```

In this example the tumor sample has status 1 and the normal sample has status 0. Both rows carry the same patient value, `patient1`, so the two tissues are listed under one person. If she uses the skill's `scripts/generate_samplesheet.py` instead of writing the file herself, the script prompts for tumor/normal status when it is not auto-detected.